After two hours of talking through a cookbook's structure with Claude, Rosalind, the editor, has a long conversation holding several real decisions, the reasons behind them, and a scatter of tasks. Rereading all of it next month is not realistic.

The XMemo plugin for Claude offers a skill for this, distill-session. XMemo gives Claude a user-owned memory shared with the user's other AI tools, and distill-session turns an important Claude conversation or work session into concise, retrieval-ready XMemo outcomes. Its listed uses include summarizing key points, preserving decisions and rationale, and extracting TODOs. Rosalind can have Claude use the skill at the end of the session. The choice to order chapters by season is a decision with a rationale to preserve, and the photographs still to be commissioned are TODOs to extract.